**`max_tokens`, `server_timeout` and `pause_turn` don't guarantee a token**

`max_tokens`, `server_timeout` and `pause_turn` are `stop_reason` values that can arrive without a resumption token under Resumable Messages, a Claude API beta. When such a response has no `available` token, `stop_details.resumption` has a different type, for example `unavailable`. The stop reason alone is therefore not enough to decide that a turn can be resumed. A stop with `model_context_window_exceeded` is handled in the same category, as a response that has no token.